A handler for the Claude Compliance API Activity Feed that looks only at `actor.email_address` will miss the address on pre-sign-in events. When an action happens before authentication finishes, as with `sso_login_initiated`, the address is reported under `unauthenticated_email_address` instead. Checking `actor.type` reveals these cases: the feed gives them the value `unauthenticated_user_actor`.